An IT administrator at a school district is writing a Claude prompt that routes help desk tickets to the hardware, accounts or network queue. He has two thousand old tickets and intends to paste in the first five he sees as samples.

Sample input/output pairs in a prompt are the basis of multi-shot prompting, and two guidelines apply to picking them. Choose representative examples that cover the most important use cases, and include corner cases that might trip up the model. So he selects a password reset and a broken projector, which are his most common tickets, then adds an ambiguous one:

```
<sample_input>
My laptop says no internet, but so does everyone else's in room 12.
</sample_input>
<ideal_output>
Network
</ideal_output>
```

This ticket mentions a laptop but belongs to the network queue, which makes it a useful corner case beside the everyday ones.